Before rolling out contracted prices, a cloud cost analyst at a retailer asks two things: will Claude Code add anything to the rates she enters when developers use fast mode or US-only inference, and how does a company-wide discount combine with them?

In the managed `modelPricing` setting (Claude Code v2.1.242 or later), a row under `overrides` is used exactly as written. Claude Code adds neither the fast-mode surcharge nor the US-only-inference rate. A `multiplier`, when set, is applied on top of the row's rates:

```json
{
  "modelPricing": {
    "multiplier": 0.85,
    "overrides": {
      "claude-sonnet-4-6": {
        "input": 2.4,
        "output": 12,
        "cacheRead": 0.24,
        "cacheWrite": 3
      }
    }
  }
}
```

Here Sonnet 4.6 input works out to 2.4 × 0.85, or $2.04 per million tokens. If her row rates already include the discount, adding the `multiplier` would discount them twice.